**Q: A colleague told me that Claude's Affinity plugin has tools for making notes and reminders as well as fetching them. Is she right?**

She is. The Affinity plugin for Claude includes both get and create tools for notes and for reminders. Four tools concern notes: `get_notes`, `get_notes_for_entity`, `get_entities_attached_to_note` and `create_note`. Two concern reminders: `get_reminders` and `create_reminder`. The `create_note` and `create_reminder` tools are two of the plugin's three create tools, the third being `create_list_entry`. The Affinity listing in the Claude marketplace names preparing for meetings with the user's actual notes as one of the plugin's uses.